Halfway through June, a graduate student wants to see how his use of Claude shifted over the whole thesis-writing stretch, but the summary in front of him covers only May.

Claude's monthly recap loads for the past month by default. Clicking the "Past month" dropdown at the top lets him switch to the past 3 months, past 6 months, or past year. Each range ends with the last full month, so in mid-June every option stops at the end of May. There is one exception: if he had no activity last month, "Past month" shows the current month so far.

On the web or Claude Desktop, the recap is under Settings > Wellbeing, with "View" under Reflect. It needs memory turned on and a Free, Pro, Max, or Ultra plan; Team and Enterprise plans don't have it.